**Both analytics APIs are listed under the Admin API, so aren't they one API?**

*The Admin API reference shows Claude Code analytics and Enterprise analytics side by side. I took that to mean one service with one key. Wrong?*

They share a place in the Admin API reference, but they are two separate product analytics APIs from Anthropic. The Claude product your organization manages decides which one you need.

For organizations on the Claude Platform, the Claude Code Analytics API is the match. It takes a Console Admin API key, which an organization admin creates in the Claude Console. Claude Enterprise organizations use the Claude Enterprise Analytics API, which takes an Analytics API key that the primary owner creates in claude.ai. The key type, the place where it is created and the role that creates it all differ.